`setup.skip` normally stays `true` on an Argo CD install of the Claude Enterprise MCP tunnel stack that uses your own certificate authority (CA). Switch it to `false` for one full sync, and then back to `true`, in these cases:

- You have a new CA, at the sync that replaces your own CA.
- You have a new cluster.
- The Secret that the setup component created was lost.
- You have a new tunnel ID or domain, at the sync that corrects a wrong MCP tunnel domain or ID.

```yaml
setup:
  skip: false
```